**Q: Every caption message Zoom's web Video SDK sends me is finished text, so I can append each one to my transcript, right?**

Not every one. In the Zoom Video SDK for Web, the payload of the `caption-message` event has a boolean field, `done`. When `done` is true, the message is a final transcription and should be displayed permanently. When it is false, the message is an interim result and should be updated in place rather than added as a lasting line. The transcription guide in the partner-built Zoom plugin for Claude branches on that field, handing the text to one of two display functions that your app supplies:

```javascript
client.on('caption-message', (payload) => {
  const { displayName, text, done } = payload;
  if (done) {
    addFinalTranscription(displayName, text);
  } else {
    updateInterimTranscription(displayName, text);
  }
});
```